**Our team ships a plugin whose hook blocks certain actions. I assume that protection follows people into SSH sessions in Claude Desktop, since the plugin gets copied over. Right?**

Don't assume that. Claude Desktop does copy the plugin to the remote machine, but it can omit the plugin's hooks when it does, and an omitted hook doesn't run in the SSH session. That means it blocks nothing there. One example is Windows: if the user's computer or the remote machine runs it, Desktop leaves the hooks out. When an organization depends on a hook to block actions, the fix is to have its administrator define that hook on the remote machine itself.